When a Model Context Protocol (MCP) client requests a URI that matches no resource, the MCP specification used to recommend error code `-32002`. The accepted replacement is `-32602` (Invalid Params):

```json
{
  "jsonrpc": "2.0",
  "id": 2,
  "error": {
    "code": -32602,
    "message": "Resource not found",
    "data": {
      "uri": "file:///nonexistent.txt"
    }
  }
}
```

That switch was made by SEP-2164, "Standardize Resource Not Found Error Code", a Standards Track proposal dated 2026-01-28 whose status is Final. Protocol changes made after its finalization appear in the current specification and changelog, not in the SEP.